**Open in > Terminal (copy command) and `/teleport` inside a cloud session**

These two options supply the command that pulls a Claude Code cloud session into your terminal. At claude.ai/code, **Open in > Terminal (copy command)** in the session menu copies a command for you to paste into the terminal. Inside the cloud session itself, typing `/teleport` gives you the command for that session:

```bash
claude --teleport <session-id>
```

Run it from a checkout of the session's repository.